**Several unknown model IDs in one Claude Code process**

One Claude Code process can use more than one model ID, since a subagent or background functionality may run on a different ID from the main conversation. If two of those IDs are unrecognized, Claude Code reports them on two separate lines. A single ID is reported just one time within that process, however many requests use it. Each of these reports starts with `[claude-code:unrecognized_model]`.